An on-call engineer writing up a plan has shown a piece of code and wants the reviewer to stop and consider a danger in it before approving. The html-plan plugin, from the anthropics/claude-plugins-community repository, builds a plan as a tree of claims, each backed by an exhibit such as a mockup, schema or code slice. For a risk the reader should weigh, it offers the `doc-note` block, placed under the exhibit. Its form is:

```html
<doc-note tone="info|warn|risk|ok|idea"><strong>Risk</strong> One or two sentences.</doc-note>
```

The `tone` attribute takes one of `info`, `warn`, `risk`, `ok` or `idea`, so the engineer would pick a single value such as `tone="risk"`. The note opens with a bold label and keeps its body to one or two sentences.